Leon opens his GitHub pull request to find that Claude has withdrawn, saying its requests were being turned down. His instinct is to restart it over and over until it gets through.

The comment is from PR Steward, the Claude Code feature that watches pull requests: `Claude PR Steward stopped watching this pull request because several of its requests to the model were declined`. PR Steward stopped so that it wouldn't keep sending requests that were being declined.

Leon can finish the remaining work himself, or start PR Steward again if the comment says how. Repeated restarts carry a cost, though. A new session is billed as usual, and it can also stop if its requests keep being declined.